A developer who wants to state what counts as success for work done in Claude Managed Agents can configure success criteria. Evaluation hooks are available alongside those criteria. Both belong to the outcomes feature: the developer writes an outcome definition, and the name to look for on platform.claude.com among the Managed Agents topics is Define Outcomes.